# A retry policy for the Security posture endpoint, in Python

Failures from the Compliance API's `GET /v1/compliance/organizations/{organization_id}/security_posture` use the standard Compliance API error body. They fall into three groups: fix the request, wait for `retry-after`, or back off. This function takes the HTTP status and the body's `error` object and picks an action.

```python
def next_step(status, error):
    code = (error.get("details") or {}).get("error_code")
    if status in (400, 401, 403):
        return "fix the request or key"
    if status == 404:
        return "no immediate retry; result unknown"
    if status == 429:
        return "wait for retry-after"
    if status == 503 and code == "posture_evaluation_failed":
        return "wait for retry-after, then retry"
    if status == 504 or (status == 503 and code is None):
        return "exponential backoff"
    return "unhandled"
```

The first branch needs a correction before another attempt. A 400 `invalid_request_error` points to a missing or invalid `anthropic-version`, a query parameter, or a parent organization without the Compliance API enabled, and `error.message` names the problem. A 401 `authentication_error` means the key is absent, unrecognized, or neither a Compliance Access Key nor an Admin API key. A 403 `permission_error` usually means the key has neither `read:compliance_org_data` nor `read:org_audit`.

The 404 branch does not inspect the body, since all 404s share one body, the same as for a nonexistent path. It reports the result as unknown because a 404 is no evidence of zero failed controls.

For 429 `rate_limit_error`, log `error.message`: it tells whether the shared Compliance API limit or this endpoint's lower limit ran out.

A 503 splits on `error.details.error_code`. With `posture_evaluation_failed`, the result could not be produced; if that keeps happening for one organization on later runs, contact Anthropic support once. Without a code, it is temporary, like a 504 `timeout_error`.